Migrating an integration away from header-based unbuffered tool input on the Claude API involves two edits. Delete `fine-grained-tool-streaming-2025-05-14` from the request's beta headers, then mark the individual user-defined tools that should keep fine-grained tool streaming. These edits become mandatory once the request includes a browser use or computer use toolset entry, because pairing either entry with that header gets the request rejected. The per-tool replacement for the header is `eager_input_streaming`, set to `true`.